**Q: The tags clutter up my research-start roadmap. Since everything in it is unverified anyway, they're basically interchangeable and Claude can just drop them, right?**

No. The research-start skill in the legal-clinic plugin of Anthropic's claude-for-legal repository tells Claude never to strip or collapse the tags that show where a citation came from. They are not interchangeable: according to the skill, citations tagged `verify`, meaning `[web search — verify]` and `[model knowledge — verify]`, carry higher fabrication risk and should be checked first. The tags let a student tell which leads are raw research, such as a `[Westlaw]` or `[CourtListener]` result, and which are model guesses to verify against a primary source.